**Q: My tool run failed and `runner.done()` rejected. Is that runner dead now, or can I retry with it?**

You can use it again. In the Anthropic TypeScript SDK, `done()` on a `BetaToolRunner` (the object returned by the beta `anthropic.beta.messages.toolRunner()`) gives a promise for the final message, and that promise rejects if the run fails. Leaving the loop over a stream that has failed counts as a failed run. After the failure the runner can be iterated again, and a later `done()` call returns the promise for that next run:

```ts
// After a failed run, iterate the same runner again
for await (const message of runner) {
  console.log('Message:', message);
}

const finalMessage = await runner.done();
```

Call `done()` afresh for the retry instead of reusing the promise that already rejected.